A hiking-trail guide site hosts its Claude-backed route describer on Azure App Service. The developer's first attempt to fetch an identity token targets `169.254.169.254` and never gets through.

That address belongs to the Azure Instance Metadata Service (IMDS), which is not reachable from App Service, Functions or Container Apps. For Workload Identity Federation, where a Microsoft Entra ID token is exchanged for a Claude API access token, these three platforms expose their own local token endpoint once a managed identity is attached. Two environment variables describe it, and the request is assembled from them:

- **URL:** the value of `IDENTITY_ENDPOINT`
- **Header:** `X-IDENTITY-HEADER`, set to the value of `IDENTITY_HEADER`
- **Version:** `api-version=2019-08-01`

If the app has more than one user-assigned identity, `client_id=<IDENTITY_CLIENT_ID>` selects one. The JSON Web Token that comes back is what the service exchanges at Anthropic's `POST /v1/oauth/token`.